Claude 4.7 and later models use about 30% more tokens for a given text than earlier Claude models do. A comparison built on tokens is therefore tilted from the start: the newer models look more expensive by construction. When you evaluate an upgrade on the Claude Platform, compare on cost per solved task. That measure also accounts for failed attempts, which still bill their tokens.